Claude Design, Anthropic's product for building visuals with Claude, has partner integrations that the partners describe in their own terms. Replit says the Claude Design MCP integration lets builders design on-brand apps in Claude Design and then build, refine, and ship them in Replit. Lovable says ideas can come to life inside Lovable as production-ready applications. Vercel says an interface can be pushed straight to Vercel to ship. Wix says Claude Design connects to Wix Headless, which gives designers a path to Wix's backend infrastructure.